A backend that calls `POST /v1/messages` in one production workspace on Claude Platform on AWS, and authenticates with an API key, needs two IAM statements. The first holds five minimal inference actions on the workspace ARN and would suffice alone under AWS SigV4. The second exists because API key authentication requires `CallWithBearerToken` on `"*"`.

```json
{
  "Version": "2012-10-17",
  "Statement": [
    {
      "Effect": "Allow",
      "Action": [
        "aws-external-anthropic:CreateInference",
        "aws-external-anthropic:CountTokens",
        "aws-external-anthropic:GetModel",
        "aws-external-anthropic:ListModels",
        "aws-external-anthropic:GetWorkspace"
      ],
      "Resource": "arn:aws:aws-external-anthropic:us-west-2:123456789012:workspace/wrkspc_01AbCdEf23GhIj"
    },
    {
      "Effect": "Allow",
      "Action": "aws-external-anthropic:CallWithBearerToken",
      "Resource": "*"
    }
  ]
}
```